To collect open-ended answers in people's own words, a survey can let opted-in clients speak into a smartphone in their native language, up to five minutes per answer. Each recording is transcribed by an engine and tagged by Claude Opus for sentiment, emotion and theme, with a dashboard refreshing as responses come in. Pacific Community Ventures built a tool that works this way more than three years before the Claude case study about it, and the tool is named AIKKA.